**Q: I define my Claude tools in Ruby with `BaseTool`. Is there any supported place to set strict mode or cache control on them, or does the class not cover that?**

There is one, as long as your SDK is recent enough. Version 1.63.0 of the Anthropic Ruby SDK, released on 2026-08-18, added `tool_options` to `BaseTool`. It covers tool options such as `strict` and `cache_control`, and those two are examples rather than the complete list.

A project locked to version 1.62.0 (2026-08-13) or earlier predates `tool_options`, so upgrade to 1.63.0 or later before relying on it. That release also included additions to files and memory stores, along with updates to skills, files and user profiles.